A one-word verdict, "ALLOW" or "BLOCK", is the reply a prompt-based moderation filter should get back from the Claude API. The prompt asks for that by ending with "Based on the guidelines above, classify this text as either ALLOW or BLOCK. Return nothing else." Before sending, the `{{USER_TEXT}}` placeholder in the template is swapped for the real user-generated text. This closing instruction comes from the March 3, 2024 Claude Cookbook recipe "Building a moderation filter with Claude".